**"Allow members to export their own data"**

"Allow members to export their own data" is an organization setting on Claude Team and Enterprise plans. Once an owner turns it on, members can export their own chats by clicking the "Export data" button under Settings > Privacy on the web app or Claude Desktop. A member who doesn't see that button should ask an owner whether the setting is on. Primary Owners don't get the button in their personal settings.